**Q: I already have an account with an app that now offers "Continue with Claude." Will clicking it just find my old account? If it makes a duplicate, Anthropic can merge them, surely.**

It depends on how the existing account was made, and Anthropic can't merge duplicates. With Sign in with Claude (beta), there are three cases:

- **Created with Claude:** select "Continue with Claude" to get back in.
- **Same email as your Claude account:** each app decides. It may open that account, or have you log in to it once.
- **Different email:** select "Use a different login," since continuing with Claude may produce a second account.

If you already have two accounts, contact the app's team.